Two `anthropic-workspace-id` values can live side by side in one C# program that calls the Claude API: one on the original client, another on a copy. Requests made through the copy carry the new header, and the original stays as it was built. Anthropic's C# SDK creates that copy with `WithOptions`.

```csharp
AnthropicClient client = new(new ClientOptions
{
    ExtraHeaders = new Dictionary<string, string> { ["anthropic-workspace-id"] = "wrkspc_..." },
});

var otherWorkspace = client.WithOptions(options => options with
{
    ExtraHeaders = new Dictionary<string, string> { ["anthropic-workspace-id"] = "wrkspc_other" },
});

var message = await otherWorkspace.Messages.Create(new MessageCreateParams
{
    Model = "claude-opus-5-6",
    MaxTokens = 1024,
    Messages = [new UserMessageParam { Content = "Hello" }],
});
```